**Troubleshooting the S3 reference session store (Claude Agent SDK for Python)**

The entries below apply to `s3_session_store.py`, the reference `SessionStore` adapter that mirrors transcripts to S3. It writes one JSONL part file per `append()` at `s3://{bucket}/{prefix}{project_key}/{session_id}/part-{epochMs13}-{rand6}.jsonl`, and `load()` rebuilds the transcript by listing, sorting and concatenating those parts.

*Entries come back in the wrong order.* Part files are ordered by the client-side wall clock. When several writer instances have clocks that differ by more than 1 second, `load()` may return out-of-order results. Synchronize the clocks with NTP, or allow only a single writer per session.

*Loading a long session is slow.* Check the number of part files. Above 1000, pagination in `load()` remains correct, but latency grows linearly with the count. Consider compacting parts periodically.

*The conversation ran normally, yet the stored transcript has gaps.* A failed `append()` never blocks the conversation. The failure is logged and a `MirrorErrorMessage` is emitted, and this holds for every session store adapter. Look for those messages, and set up monitoring on them in production so that gaps in the mirror do not go unnoticed.

*Old transcripts are still in the bucket.* The adapter never deletes objects on its own. Its `delete()` method removes all parts for a session, but it runs only when your code invokes `delete_session_via_store()` from the SDK. To expire transcripts, configure an S3 lifecycle policy on the bucket/prefix.

*Local transcripts were cleaned up, but the S3 copies remain.* The two are handled separately. The CLI's `cleanupPeriodDays` setting sweeps transcripts on local disk under `CLAUDE_CONFIG_DIR`, independently of what is stored in S3.